**Safety Case and Transcript storage: validation and visibility**

**Safety Case and Transcript storage** is validated when you save it on a Claude Platform workspace's Data retention page. Anthropic checks that the selected bucket is set up for Transcripts and Safety Cases, and a refusal stops the whole save. The setting is part of Enterprise Frontier Safeguards (EFS), in beta. If the page doesn't show it while the **Enterprise Frontier Safeguards** card is selected, get in touch with your Anthropic account team.